**Q: Since MCP doesn't cap header size, I can send values as large as I like through any server, correct?**

No, the HTTP infrastructure in the path still has caps. SEP-2243 (created 2026-02-04, Final), the Model Context Protocol proposal that mirrors request data into headers on the Streamable HTTP transport, sets no size limit itself, but it notes that common infrastructure imposes its own. The range runs from 4–8 KB on some servers, with Apache at about 8190 bytes as an example, up to 128 KB on others, such as Cloudflare. Oversized headers are rejected with `413 Request Entity Too Large` or `431 Request Header Fields Too Large`. The SEP preserves the accepted design, and the current MCP specification is the authority on requirements.